**Desktop Extensions stopped loading after a Claude Desktop update**

*Our `.mcpb` extensions vanished once we updated Claude Desktop in July 2026. We never touched the managed config, and extensions are on by default, right?*

They were on by default until Claude Desktop v1.19367.0, released on 2026-07-07. That release changed the default of the managed configuration key `isDesktopExtensionEnabled` from `true` to `false`. From then on, Desktop Extensions, meaning both `.dxt` and `.mcpb` files, no longer loaded unless they were explicitly enabled.

An untouched configuration is exactly the case this change affected, because a deployment that never set the key picked up the new default. To get the extensions loading again, have an administrator set `isDesktopExtensionEnabled` to `true` explicitly in the managed configuration.